Leaving a workflow run paused is not a safe way to keep it for later in Claude Managed Agents (beta). Each run that an agent starts through dynamic workflows has a lifetime, 24 hours by default, and the time might keep passing during the pause. Your application can't set that lifetime; only the agent can give a run a shorter one. A run still open when its lifetime is over, paused or not, ends with `result.error.type` set to `timeout_error`.